Readers of a mathematics blog keep telling its author that they followed every line of his latest proof but cannot say what made it work. The insight sits in the ninth paragraph, among routine estimates.

Anthropic's math-olympiad plugin addresses this under "Order," one of the questions in its Presentation Pass Prompt for rewriting verified proofs (file `presentation_prompts.md`). The sequence it prescribes has three parts: lead with the main statement, follow with the one idea that makes it work, and then give the details. The prompt also says to isolate the one genuinely clever step, noting that "there's almost always exactly one," and to let everything else be obviously routine by contrast. Applied to the blog post, the theorem opens the piece, the insight from the ninth paragraph comes next, and the estimates follow it.